**Finding an example agent for spreadsheets**

A developer who wants to see an agent built around spreadsheet work can find one in the anthropics/claude-agent-sdk-demos repository. That example is focused on Excel, and it relies on a skill named xlsx to handle spreadsheet files. It comes with a Python environment and sample budget and income data. The folder to open for this Excel-specialized agent is `excel-demo/agent`.